# Design note: alerting on failures in Claude spans

An alert on the OpenTelemetry status `ERROR` alone doesn't capture what several spans from the Claude API and the Anthropic SDK report. In these traces, `OK` means that the step completed, `ERROR` that it failed, and unset that it stopped without doing either. The rules below adjust for each span.

**Outcome evaluations: alert on the result.** In Managed Agents sessions, `anthropic.session.outcome_evaluation` has the status `OK` for the results `satisfied`, `needs_revision`, `max_iterations_reached` and `failed`. Only `interrupted` differs, and it leaves the status unset. A rule for failed evaluations therefore matches `anthropic.session.outcome_evaluation.result` equal to `failed`.

**Tool errors: watch the tool span.** When a tool's code raises an error in the SDK's Messages tool runner, that tool's span gets the status `ERROR` and the loop carries on. An errored tool span is not evidence that the loop ended.

**Loop failures: read `error.type` on the runner span.** The `anthropic.messages.tool_runner` span lasts until the loop ends. For a failed loop, `error.type` names the error type of the request that ended it, and the value `client_error` means that the runner itself failed. A runner that the application stopped has an unset status, so the failure rule excludes it.

**Compaction: the attribute depends on the product.** On `anthropic.compaction`, the span for the API compacting the context, `error.type` is set when the API request failed during the compaction, and it holds that request's error type. It appears only on spans for Messages API requests, so a rule built on it never matches a compaction in a Managed Agents session.